Five standard `.env` keys cover the configuration of a Zoom REST API integration: an OAuth app identity (`ZOOM_CLIENT_ID`), the app's secret (`ZOOM_CLIENT_SECRET`), a value for the account token grant (`ZOOM_ACCOUNT_ID`), an authorization callback URL (`ZOOM_REDIRECT_URI`) and a secret for validating webhook signatures (`ZOOM_WEBHOOK_SECRET`). This list comes from the environment variables reference in the rest-api skill of the Zoom plugin for Claude, which lives under `partner-built/zoom-plugin` in the knowledge-work-plugins repository that Anthropic publishes on GitHub. Only the first two keys are marked as always required.